Every change should finish with a commit message and a tag, and edits that cross a hard line should be refused. A Claude marketplace listing describes a control for each: a check covers the commit message and tag, while a guard turns away edits that cross hard lines such as "test first" or "nothing silent". Both belong to the plugin named Scapegoat.